`claude plugin update` in Claude Code treats an up-to-date plugin as success. When the marketplace has nothing newer, this command:

```bash
claude plugin update formatter@my-marketplace
```

prints a line such as `formatter is already at the latest version (1.0.0).` and exits `0`. There is one exception. The command can retry an unfinished dependency install for the plugin, and if that install fails, it prints `Failed to update plugin "formatter@my-marketplace"` with the reason and exits `1`. Versions before v2.1.287 didn't retry.